During a connector setup, a production supervisor approves a step while signed in on a colleague's account, and he expects the colleague's name to end up on the approval. In Anthropic's Claude for Manufacturing plugin, a reference implementation in the anthropics/claude-plugins-official repository, the custom-connector skill tells Claude to ask for the name on an approval and never take it from the account. Two neighbouring rules cover other things the supervisor might notice. A record that the skill hands to another skill in the plugin is saved and summarised in the reply, never pasted as raw YAML. Memory blocks are written where the plant's memory lives. All three rules follow the plugin's shared file, which the skill refers to as `../../shared/replies.md`.